**What format are the role timestamps in, and are they always set?**

*My parser for the Compliance API role list expects Unix epoch integers and never-empty values. Safe?*

Both assumptions need fixing. In the Claude Compliance API's List Compliance Roles response (`GET /v1/compliance/organizations/{org_uuid}/roles`), `created_at` records when a role was created and `updated_at` records when it was last updated. Each is a date-time string in RFC 3339 format, a standard text format for timestamps:

```json
"created_at": "2025-03-12T18:22:41.123456Z",
"updated_at": "2025-03-14T09:05:17.456789Z"
```

Either field can also be null. Declare both as nullable, check for null before parsing, and use a date-time parser that accepts fractional seconds like those in the sample values.